An expired Files API file can't be used with Claude: a Messages API request that references it fails. A file expires when it was uploaded with the optional `expires_in_seconds` parameter and that many seconds have passed since the upload. From then on, placing its ID in the `file_id` field of a content block results in a failed request.